How engineering teams are rethinking their work with AI is the subject of a series of conversations between technical leaders and the creator of Claude Code, Anthropic's Boris Cherny. The discussions cover what is changing for each leader's team: the way it builds with Claude Code, the design of the organization, and the workflows that shift along the way. The series is called Office Hours with Boris Cherny.